**What `server-side-fallback-2026-07-01` enables**

`server-side-fallback-2026-07-01` is a Claude API beta value for `fallbacks`, the opt-in parameter that makes the API re-run a request on another model, inside the same call, after a policy decline. This value works with both shapes of the parameter: the array form that lists models, and the scalar form `fallbacks: "default"`. The Python example uses the array form:

```python
response = client.beta.messages.create(
    model="claude-fable-5-2",
    max_tokens=16000,
    betas=["server-side-fallback-2026-07-01"],
    fallbacks=[{"model": "claude-opus-4-8"}],
    messages=[{"role": "user", "content": "..."}],
)
```